A marketer who wants to know where a piece of copy strays from the company's voice, style guide or messaging pillars needs both a list of problems and a way to repair them. Anthropic's knowledge-work-plugins repository on GitHub (anthropics/knowledge-work-plugins) includes a tool for this job that ranks each deviation by severity and pairs it with a concrete before/after rewrite. That tool is the `brand-review` skill, one part of the repository's Marketing plugin.